**Made a key in AWS KMS, but I can't select it under Encryption key on my workspace. What did I skip?**

Most likely registration: a key becomes selectable only after you've created it and registered it with Anthropic. For Enterprise Frontier Safeguards (in beta) on Claude Platform on AWS, compare your steps with this sequence:

1. Create the workspace, because the sample key policy needs its compartment ID.
2. Create the customer-managed key in AWS KMS, in the workspace's region.
3. On the Claude Console's Data retention page, select **Organization** and register the key under **Encryption keys**.
4. Switch to the workspace and select the key under **Encryption key**.

Saving after step 4 attaches the key permanently, and a key turns off some features.